Claude for Google Workspace, Anthropic's add-on that opens Claude in a sidebar in Google Docs, Sheets, and Slides, can be deployed by admins from the Google Admin console. An admin has two choices of scope: their domain, or selected groups. Anthropic stated this in its October 6, 2026 announcement that the add-on was in public beta on all paid plans.